Applying customer-style metering to an attempt's token totals, instead of request by request, yields an estimated cost. One model's SWE-bench Pro numbers from Anthropic carry this caveat, along with a small run count: one run at `low` effort and one at `high`, the level this model defaults to on the Messages API. Anyone comparing cost across Claude models should therefore read the dollar figures for Claude Fable 5.2 on this benchmark as estimates.